Making the Model Context Protocol (MCP) stateless at the protocol layer involves two separate removals, each owned by a different proposal. Sessions and the `Mcp-Session-Id` header are dropped by SEP-2567, which was created on 2026-03-11. The `initialize` handshake is dropped by SEP-2575, which explicitly leaves the question of sessions to SEP-2567. Anyone tracing why the session header disappeared should therefore look at SEP-2567, while the handshake's removal belongs to SEP-2575.